From 13:15 to 13:45, the Builder stage at Code with Claude was reserved for a conversation in two languages, Japanese and English. Anthropic assigned the moderator's role to its Head of Community, and the subject was how building with Claude differs across three countries. On the schedule, that thirty-minute bilingual conversation appeared as "Same model, three different worlds: Japan, India, Australia".